**Webhook delivery**

Webhook delivery is one of three methods for receiving events from Claude Managed Agents, next to streaming over Server-Sent Events and polling the paginated event list. Here Anthropic makes the request: it POSTs session state transitions to an HTTPS endpoint of yours, which you register in the Console. The payloads are thin, meaning they hold IDs only, and they are HMAC-signed.